Accepting the Platform Zero Data Retention terms leaves workspace retention unchanged for a Claude organization that lacks Legacy ZDR. Its workspaces stay on standard data retention. To learn which case applies, look at the setting of a new workspace on the Data retention page in the Claude Console (platform.claude.com/data-controls/retention). If Legacy ZDR is missing, ask your Anthropic account team about getting it before you separate eligible end customers' traffic from other traffic.